When a plugin that a user installed and a plugin synced from claude.ai share a name in a Claude Code cloud session, the installed one is never overridden by the synced one. This rule dates from Claude Code 2.1.239. That version also made synced plugins work with `claude plugin enable/disable <name>@synced` and gave them a distinct label in cloud sessions, showing each as `name@synced`.